Claude Opus 5.5 comes to roughly $556 USD in Anthropic's estimate for summarizing 1,000 sublease agreements that run 300,000 characters apiece. Input accounts for $432 of that total, from 108,000 tokens per agreement at $4.00 per million tokens. Output accounts for the other $124, from 6,200 tokens per summary at $20.00 per million tokens, and that output count includes thinking. The total is an estimate: output length changes between documents and between runs, so a real bill might differ.